A support team lead wants a chat notice whenever her Python triage agent moves a work item from one state to another, but not when it only rewords a title. Her script currently re-reads every item to detect the difference.

The output of `TaskUpdate`, the task-patching tool in the Claude Agent SDK for Python, reports what happened. `success` is a bool, `taskId` names the task, `updatedFields` lists the names of fields that changed, and `error` is a string or None. `statusChange` is a dict with `from` and `to` strings, or None.

```python
# output is the TaskUpdate output dict
change = output.get("statusChange")
if output["success"] and change:
    print(output["taskId"], change["from"], "->", change["to"])
```

From Claude Code v2.1.268, Claude Opus 4.7, Claude Sonnet 4.6, Claude Haiku 4.5, and earlier models have `TaskUpdate` by default, while all other models need an opt-in.